# Design note: labelling HTTP requests by Anthropic Go SDK method

Our request log records a verb and a path, and we want each entry labelled with the anthropic-sdk-go method that produced it. This note covers the beta routes we call for an environment's self-hosted work and for session events.

**Work routes that end in a fixed word.** All methods here are on `client.Beta.Environments.Work`, and every path begins with /v1/environments/{environment_id}.

| Request | Method | Go result |
|---|---|---|
| GET …/work | `List` | `*pagination.PageCursor[anthropic.BetaSelfHostedWork]` |
| GET …/work/poll | `Poll` | `*anthropic.BetaSelfHostedWork` |
| GET …/work/stats | `Stats` | `*anthropic.BetaSelfHostedWorkQueueStats` |
| POST …/work/{work_id}/ack | `Ack` | `*anthropic.BetaSelfHostedWork` |
| POST …/work/{work_id}/heartbeat | `Heartbeat` | `*anthropic.BetaSelfHostedWorkHeartbeatResponse` |
| POST …/work/{work_id}/stop | `Stop` | `*anthropic.BetaSelfHostedWork` |

The three GET rows come from methods whose string argument is `environmentID`, with params types `anthropic.BetaEnvironmentWorkListParams`, `anthropic.BetaEnvironmentWorkPollParams` and `anthropic.BetaEnvironmentWorkStatsParams`. The three POST rows come from methods called with `workID`, using `anthropic.BetaEnvironmentWorkAckParams`, `anthropic.BetaEnvironmentWorkHeartbeatParams` and `anthropic.BetaEnvironmentWorkStopParams`. For these six routes the last path segment identifies the method.

**Session events need the verb as well.** Two methods of `client.Beta.Sessions.Events` use /v1/sessions/{session_id}/events. A POST there is `Send(ctx, sessionID, params anthropic.BetaSessionEventSendParams)`, which delivers events to the session and returns `*anthropic.BetaManagedAgentsSendSessionEvents`. A GET there is `List(ctx, sessionID, params anthropic.BetaSessionEventListParams)`, whose result is `*pagination.PageCursor[anthropic.BetaManagedAgentsSessionEventUnion]`.

**Decision.** The labeller keys on the verb and the path template together, since the path alone cannot separate `Send` from `List`.